Setting `limit` on a list call to Claude Platform's Rate Limits API opts you into pagination. The parameter is optional, accepts 1 to 1,000, and works on the organization and workspace list endpoints alike. If it cuts the list short, the response's `next_page` field holds a cursor. Send that cursor as the `page` parameter with the same filters, and repeat the loop on `next_page` to collect every entry. Leave `limit` out and one response carries all remaining entries, with `next_page` set to `null`.